`<APP_ID>` or `api://<APP_ID>`? The two forms look related, yet only one can match a given Microsoft Entra token when an Azure workload seeks Claude API access through Workload Identity Federation. In v2.0 tokens, `aud` holds the audience app registration's bare client ID, while v1.0 tokens fill it with an identifier URI like `api://<APP_ID>`. Choosing the wrong form means Anthropic refuses to issue an access token. Decode a real token, copy its `aud` without changes, and place it in the `audience` field of the federation rule.